**Q: Our device profiles have `bootstrapUrl` but no inference settings of their own. Someone launched Claude Desktop during a bootstrap outage, and a scheduled task missed three runs. Will it fire three times afterward?**

No, it runs once. On Claude Desktop 3.6556.1 or later, when the bootstrap server is unreachable at launch and the device's own configuration sets no complete connection to your inference provider, scheduled tasks don't run. They stay listed, but they wait until the app gets its configuration from your server. At that point, each task that missed a run runs once.

Devices whose own configuration does set a complete inference connection follow different rules.